With only a bearer token and a region in hand, C# code has enough to call Claude Opus 4.6 on Amazon Bedrock's `bedrock-runtime` endpoint, with no AWS credentials. The Anthropic C# SDK expects both values inside `AnthropicBedrockApiTokenCredentials`, which is handed to `AnthropicBedrockClient`.

```csharp
using Anthropic.Bedrock;
using Anthropic.Models.Messages;

var client = new AnthropicBedrockClient(
    new AnthropicBedrockApiTokenCredentials
    {
        BearerToken = "your-bearer-token",
        Region = "us-west-2",
    }
);

var response = await client.Messages.Create(new MessageCreateParams
{
    Model = "us.anthropic.claude-opus-4-6-v1",
    MaxTokens = 1024,
    Messages = [new() { Role = Role.User, Content = "Hello!" }],
});
```

The latest SDK release defaults to API version `2026-10-21`, which models numbered 4.6 or lower don't support on Bedrock, so keep an earlier version pinned.